Amara, a data engineer, has a detailed procedure she needs perhaps once a week. She wants it within reach in Claude Code, but she doesn't want it shaping every quick question she asks in between.

The choice is between two mechanisms that differ in scope. CLAUDE.md files are always loaded and shape every interaction. A skill, a reusable workflow defined in `.claude/skills/`, is loaded on demand: either someone invokes it explicitly, or Claude matches the current task to the skill's description field. That makes skills the right place for workflows that should be available but not applied to every prompt. Amara puts her weekly procedure in a skill and keeps CLAUDE.md for rules that should hold in every conversation.